**Q: MCP connector beta header for Claude Platform on AWS? And for Microsoft Foundry?**

Both platforms have the same two choices for Messages API requests: `mcp-client-2026-11-21` or `mcp-client-2025-11-20`. One of them is required, since the MCP connector, which lets Claude use tools on remote Model Context Protocol servers, is in beta.

Watch out for `mcp-client-2026-09-15`. It's listed for the Claude API and Claude Models on Google Cloud (Anthropic managed), but not for Claude Platform on AWS or Microsoft Foundry. If one codebase targets several of these platforms, `mcp-client-2026-11-21` and `mcp-client-2025-11-20` are the values listed for all four.